**My Page indexing report in Search Console shows a pile of excluded URLs. A colleague told me some exclusions are normal and that the Automations.app plugin for Claude can separate those from real trouble. Is she right?**

She is. The Google Search Console – Automations.app plugin includes a skill named `gsc-page-indexing-triage`, and its Claude marketplace listing says the skill distinguishes expected exclusions from indexing problems. It works from the Search Console Page indexing report, interpreting both the trends in that report and the exclusions it shows. The interpretation is done by template, so pages are considered according to the page template they share. Indexing is one of the areas the listing names for the plugin's 12 skills, alongside URL inspection and sitemaps, and the skills are described as read-only.